Dispatchers at a roadside-assistance company watch a written plan appear on screen while a stranded driver waits on the phone. The plans come from Claude Fable 5.2 (`claude-fable-5-2`) through the Messages API, and the team likes their quality. The complaint is the pace: the text arrives more slowly than dispatchers want, and the company is willing to pay more to speed it up.

Fast mode is the feature for this. It gives faster output from Claude Fable 5.2 in Messages API requests, so the team keeps the model it has chosen. The trade-off is premium pricing. The model's base prices are $8 per million input tokens and $40 per million output tokens. Because fast mode costs more, the developer might reserve it for the live dispatch screen and leave unhurried jobs alone. Setup details are at https://platform.claude.com/docs/en/build-with-claude/fast-mode.